If an application requires a person to approve deletions, Claude does not know that policy when it runs as an agent through the Claude API. The same goes for the location of the security boundary and for the UX surface the user works with. Claude's part is to emit a tool call. Dealing with that call belongs to the developer's own code around Claude, and the name for that code is the harness.